**Carahsoft contract vehicles for Claude**

Carahsoft, which resells and distributes Claude for Anthropic, makes Claude available to government entities on the GSA Multiple Award Schedule. It also offers Claude on cooperative contracts, with NASPO ValuePoint and OMNIA Partners named by Anthropic as examples. Anthropic refers buyers to Carahsoft's current contracts for the list. Commercial entities cannot use Carahsoft to procure Claude.